The gateway or cloud provider is the place to enforce who gets access when the Claude add-in for Excel, PowerPoint, Word, and Outlook is centrally configured. A member can alter the connection, and anyone who hasn't signed in to the organization isn't covered by its settings. After a member logs in with a Claude account, the add-in fetches its connection and settings centrally, yet prompts still travel to the gateway or provider. This is how the Enterprise Admin Console delivers configuration to Claude for Microsoft 365.